**"Nobody told us we were disconnected"**

A veterinary supply distributor complains that a catalog search assistant stopped working without notice. The assistant's developer had unlinked the distributor in the Claude Console and assumed that Anthropic would send word. The app uses Linked billing, part of the beta Claude Platform OAuth service.

Whether Anthropic sends an email depends on how the unlink was done:

| How you unlink | Email to the customer's Admin and Billing members |
| --- | --- |
| Back end, through `auth.claude.com` | Yes |
| Back end, through the Claude API | Yes |
| Claude Console | No |

The Console route explains the silence. Switching to a back-end route doesn't settle the matter, because Anthropic doesn't guarantee that an email is sent or delivered. The developer should add the app's own notification and tell the customer directly on every unlink, whichever route is used.